A developer inherits a recipe-scaling app for home bakers and finds `claude-sonnet-4-6` in its configuration. A colleague calls that model "old," and she worries that requests will start failing before she has time to touch the code.

Claude Sonnet 4.6 is a legacy model on Claude Platform, with the lifecycle status "Active (legacy)". It is still available, so the label does not mean that her app has lost its model. Anthropic does recommend that users of Claude Sonnet 4.6 consider migrating to Claude Sonnet 5.6, which is the current Sonnet model.

She can keep serving bakers with Claude Sonnet 4.6 while she evaluates the newer model. The Claude Sonnet 5.6 migration guide has a section on moving from Claude Sonnet 4.6 that describes what changes between the two.